**Q: What do `design-critique`, `design-system-management` and `ux-writing` each cover in the Design plugin?**

All three are skills in Anthropic's Design plugin from the anthropics/knowledge-work-plugins repository. A skill there is domain knowledge that Claude uses automatically when relevant, unlike a slash command, which you invoke explicitly.

- `design-critique` evaluates designs for usability, visual hierarchy, consistency and adherence to design principles.
- `design-system-management` manages design tokens, component libraries and pattern documentation.
- `ux-writing` writes effective microcopy that is clear, concise, consistent and brand-aligned.

They are three of the plugin's six skills, and like the others they work without any integrations connected.